Forty messages separate a wind-load simulation's start from its answer in one architecture firm's design assistant. The developer likes that Claude keeps discussing materials in the meantime, but wonders whether the long gap has a cost.

It has one. The assistant uses async tools on the Claude Messages API, which need no beta header of their own. The application answers a slow call at once with a `tool_result` block whose `status` is `"running"`, then sends a second `tool_result` for the same call when the work finishes. The result can therefore appear much later in the conversation than its call, and that distance raises the chance that someone uses prompt injection, meaning planted text aimed at Claude, to pass off fake text as the tool's result.

The developer can keep the feature, treat every tool's output as untrusted, and enforce any risky step's approval or check in application code.